Rashid has overridden blocked skills before, so when a recruiter asks him to release one, he opens its row in **Organization settings** expecting the usual choice. This time the banner reads **This kind of scan result can't be allowed.** He checks his permissions and finds he is still an Owner.

His role isn't the cause. In Claude Enterprise, skill and plugin security scanning lets Owners, Primary Owners and custom roles with **Libraries** set to **Can manage** allow a version only where its banner shows the option. Some results can't be allowed, and that sentence in the banner is how Claude says so. For a blocked skill, the recruiter who added it can still use the reason in the banner to change its files and upload it again.